Halfway through a session, a wedding-planning assistant unlocks vendor-booking tools for users who upgrade, and it deletes the oldest turns when chats grow long. Its own code assembles the `messages` array. Both habits cause 400 errors on Claude Fable 5.2, which accepts a returned `thinking` block only if the `system` prompt, `tools` and messages before it are unchanged.

The remedy is an append-only history, one that grows only at the end:

- Fix `system` and `tools` when the session starts and leave them alone.
- Deliver later instruction or tool changes as mid-conversation system messages, which have `role: "system"`. These exist only on the platforms that offer them.
- Shrink long chats on the server, with compaction or context editing, instead of cutting turns in client code.

Resending the same failed request body doesn't clear the error.